A container, run for example with Docker or Podman, is the baseline way to isolate a third-party Model Context Protocol (MCP) server on your own machine. Give it no volume mounts beyond what the server needs. The stdio transport, in which the client and server communicate over stdin and stdout, needs no changes: the client talks to the container's stdin and stdout exactly as it would to a bare process. When unsure, put every third-party server in a container and mount only the directory it is meant to work on.